**Q: I keep seeing MCP resource addresses with curly braces in them and others without. Are those different things, or is it just style?**

They are the two types of resource in the Model Context Protocol (MCP), where a resource is data that a server exposes at a URI.

A **direct resource** has a static URI that never changes, such as `docs://documents`. A **templated resource** has a URI with parameters, written in braces, such as `docs://documents/{doc_id}`.

Use a direct resource for static data and a templated resource for a parameterized query. In a document server, the list of all documents fits a direct resource, since one fixed address is enough. Fetching a single document fits a templated resource, since the client must say which document it wants by filling in `doc_id`.